One test of Kenji's Claude Code plugin keeps scoring 0, and its error reads `scaffold failed`. His preparation script downloads a large archive, which sometimes takes three minutes, and it also writes project settings that he expects Claude Code to pick up.

Both problems come from the rules that `claude plugin eval` (Claude Code v2.1.269 or later) applies to a scaffold script, the Bash file named in `context.scaffold_script` and run with `--scaffold`. If the script exits non-zero or runs longer than 120 seconds, that run scores 0 with the `scaffold failed` error. Kenji needs a script that finishes within the limit and exits with status zero.

The settings won't take effect at any speed, since project configuration written by the script isn't loaded. A scaffold script is for files and git state only.